Competitive positioning can be drawn two ways: as a scatter/bubble chart, which also suits growth vs. valuation, or as a 2×2 matrix, which also suits a product portfolio. A revenue bridge, a margin analysis or a DCF build-up is shown as a waterfall. Peer rankings and the valuation football field use horizontal bars. Anthropic's initiating-coverage equity research skill lists these choices in the chart-type reference of Task 4 (Chart Generation), in the `anthropics/financial-services` repository.